**With the Zoom Android Meeting SDK, am I right that creating breakout rooms gives back a result code I check directly?**

That's correct. As the breakout rooms reference in the partner-built Zoom plugin (anthropics/knowledge-work-plugins) shows it, `creator?.createBreakoutRoom(5)` makes five rooms and returns an error code, which you compare against `SDKError.SDKERR_SUCCESS`. Here `creator` is the helper returned by the breakout room controller's `getCreatorHelper()`. For a room with a chosen name, call `creator?.createBreakoutRoomWithName("Engineering")`.

```kotlin
val creator = boController?.getCreatorHelper()

val error = creator?.createBreakoutRoom(5)  // Create 5 rooms
if (error == SDKError.SDKERR_SUCCESS) {
    Log.d("Breakout", "Rooms created")
}

// Create room with name
creator?.createBreakoutRoomWithName("Engineering")
```